**"Context is everything" for Claude agents**

"Context is everything" is one of the agent qualities in the Claude Academy course "Claude with Amazon Bedrock". It rests on the point that Claude has no inherent knowledge of a user's specific environment. An agent therefore needs tools to read from the system it works with and understand its current state. How well that context is gathered directly affects the agent's performance.